Sofia, a QA analyst, has several skills in Claude Code, and some have started prompting for tools they are supposed to pre-approve through their `allowed-tools` frontmatter field. She has been invoking them one at a time and noting which ones ask.

If her organization has set `allowManagedPermissionRulesOnly` in managed settings, there is a quicker way. That setting makes Claude Code ignore `allowed-tools` in project and personal skills (on Claude Code v2.1.282 or later) and in certain other sources, sending those tools through managed rules and the normal permission prompt.

Running `/status` lists each skill whose `allowed-tools` Claude Code has ignored. The list covers what has been ignored so far in the current session, so Sofia should run it after the prompts have appeared.